# A short vocabulary for Enterprise Frontier Safeguards reviews

Enterprise Frontier Safeguards on Claude Platform is a beta feature. An organization uses it under its agreement with Anthropic, such as the Internal use only terms, the Commercial Terms of Service and the Service Specific Terms. These terms come up in every review.

**Case bucket.** The storage bucket that you pick under **Safety Case and Transcript storage**. Anthropic and your team exchange files through it. The prefixes below are Amazon S3 paths.

**Safety Case.** A request that your team investigate a set of messages. Anthropic delivers each one as a JSON file under `review-cases/`, which triage staff and reviewers read.

**Transcript.** A readable copy of one message in a Safety Case, stored under `transcripts/flagged/` for reviewers. Anthropic writes one only for a message that it has a copy of.

**Response file.** What your reviewers write under `review-responses/` after they investigate, one for each Safety Case. Anthropic then closes the case.

**Safety Notice.** A message that Anthropic can send about your Safety Cases. Those that it writes as files appear under `review-notices/`, one file each, for triage staff and reviewers.

**Case ID.** The `id` field, which begins with `rvc_`. One value serves three purposes: it names the Safety Case file, it names your response file, and it identifies the case in the Safety Cases API.

**Workspace ID.** The `workspace_id` field, which begins with `wrkspc_` and identifies the workspace that sent the messages. It is `null` when the messages name no workspace.

**Response window.** Seven calendar days, counted from `created_at`, the UTC time at which Anthropic sent the case. A case with no valid response in that period closes with `status.reason.type` set to `window_ended`.